**Q: I've done informal risk lists for grants before. How does the Bio-Research plugin's scientific-problem-selection workflow go about risk analysis?**

In Anthropic's Skill 9 meta-framework, risk analysis is Phase 3, which uses Skill 2 and takes about 3-5 days. You extract all assumptions from the idea, categorize each as biological or technical, and score each on risk (1-5) and on time to test. From those scores you identify high-risk late-reading assumptions, design go/no-go experiments and develop mitigation strategies.

The work is recorded in a 2-page Risk Assessment Matrix. Its other deliverables are a complete assumption analysis table, the top 3 high-risk assumptions with mitigation plans, the go/no-go experiment designs and a revised timeline with decision points.